**Producer and recipient both matter**

A router on the Claude API spreads traffic between Claude Opus 5 and Claude Opus 5.5. Whether a resent thinking block is tested against its original system prompt, tools, and messages depends on two questions: which model wrote the block, and which model receives the request. Both must have preserved thinking. Claude Opus 5.5 qualifies; Claude Opus 5 doesn't, so it neither runs the test nor has its blocks covered. The test is the prefix check, which also runs on some cloud platforms.